An operator who restores a database backup of self-hosted Claude Managed Agents can lose agent files for good, despite having switched idle cleanup off. The files at risk sit in `/workspace` and belong to sessions that began after the backup was taken. The moment of loss is the sandbox start near the end of the restore, so copying those files out must come before it.